**Design note: narrow allowing and wide blocking in Claude Code plugin policy**

Claude Code has two managed lists for plugin marketplaces, the catalogs it installs plugins from. `strictKnownMarketplaces` allows sources and `blockedMarketplaces` denies them. They accept the same source objects, but the same entry covers different ground in each list. The blocklist is evaluated first, so a source present in both is blocked.

| Question | Allowlist | Blocklist |
| :- | :- | :- |
| Does a `github` entry cover the equivalent `git` URL? | No | Yes, and a `git` entry covers the `github` form |
| Do a `.git` suffix or trailing slash matter? | Each is a different value | Not for one `github.com` repository |
| Does the URL form matter? | `ssh://` in place of `https://` is a different value | `git@` and `https://` forms of one `github.com` repository match the same entry |
| What does a missing `ref` or `path` mean? | Each must match or be absent on both sides | Every ref and path of the matched repositories is blocked |
| Is the owner in `owner/*` case-sensitive? | Yes | No |

On the allowlist, then, an entry for `your-org/your-marketplace` with no `ref` doesn't admit a source with `ref: "main"`, and a marketplace that developers add from several sources needs an entry for each. Owner-wildcard entries are the exception for `path`: they accept any path unless one is pinned. An allowlist `url` entry is compared on its `url` value alone, without `headers`.

On the blocklist, a single entry is enough to deny every marketplace repository under one GitHub owner:

```json
{
  "blockedMarketplaces": [
    { "source": "github", "repo": "untrusted-org/*" }
  ]
}
```